A podcast notes app gets answers from Claude on the developer's iPhone, yet the identical build can't authenticate in the Simulator. It uses the keyless option of Claude for Foundation Models, the beta Swift package for Apple's Foundation Models framework on the OS 27 betas.

That option, `.appAttest`, relies on Apple's App Attest service to prove the app is genuine, and it needs a physical device. Neither the Simulator nor hardware lacking a Secure Enclave can perform the attestation. The remedy is to choose the credential by where the app runs:

```swift
// Simulator
ClaudeLanguageModel(name: .sonnet5, auth: .apiKey("YOUR_API_KEY"))

// Physical device
ClaudeLanguageModel(name: .sonnet5, auth: .appAttest(clientID: "clid_..."))
```

The key is for development only and stays out of the release. One more limit applies: App Attest authentication works only when the app sends its requests to the Claude API at `api.anthropic.com`.